A 9pt floor on font size and a 300 DPI floor on resolution are two of the rules meant to keep equity research charts readable. Alongside them sit three more: one professional color scheme carried through every chart, an undistorted aspect ratio, and images free of pixelation or artifacts. Together these five checks make up the "Visual Quality" list in the Task 4 chart-generation reference of the initiating-coverage skill, which Anthropic publishes in the `anthropics/financial-services` GitHub repository.